# How to prepare for payday with the Claude Small Business plugin

The Claude Small Business plugin is available on Pro, Max, Ultra, Team and Enterprise plans, in Claude on the web or the desktop app. It bundles skills, which are instruction sets for specific tasks. You run a skill by typing `/` and picking it from the list, or by describing the job in plain English. Four skills help in the days before payroll.

1. **Get oriented with `business-pulse`.** It returns a single page with cash, the sales trend, pipeline, this week's calendar and the one thing that most needs you. It draws on all connectors.
2. **Look ahead with `cash-flow-snapshot`.** The skill reads cash, invoices, bills and incoming settlements, then builds a 30/60/90-day forecast and flags the tight weeks. Its tools include Intuit QuickBooks, Xero, Stripe, PayPal, Ramp and Gusto.
3. **Collect what you are owed with `invoice-chase`.** If payday lands in a tight week, have this skill rank your overdue invoices. It drafts one reminder per invoice, fitted to how that customer has paid before. It works with tools such as Airwallex, Gmail, Microsoft 365, Intuit QuickBooks, Stripe and Xero.
4. **Ready the run with `payroll-prep`.** It checks timesheets, flags anything that looks off and gets payroll to the point where you submit it. Its tools are Gusto, Intuit QuickBooks, MYOB, NetSuite, Notion, Xero and Zoho Books.

Steps 2 through 4 can also be one request: `/plan-payroll` runs `cash-flow-snapshot`, `invoice-chase` and `payroll-prep` in sequence. Claude shows you the result before anything sends, posts or pays, so read the reminders and the flagged timesheets before you approve.